# Walkthrough: a first week building on Claude Platform with `ant`

**Monday: install.** Lee wants the Anthropic CLI, `ant`, which turns each Claude API resource into a shell subcommand. On a Mac, Homebrew does the job:

```sh
brew install anthropics/tap/ant
```

A colleague who prefers compiling uses Go 1.26.11+ instead:

```sh
go install github.com/anthropics/anthropic-cli/v2/cmd/ant@latest
```

**Tuesday: experiment.** Lee sends a few requests without composing any JSON. Short ones use typed flags, and longer ones arrive as YAML on stdin. When a value is stored in a file, Lee writes it in `@path` form, and `ant` places the file's contents into the stdin body or the structured flag value.

**Wednesday: try a beta resource.** Commands that begin with the `beta:` prefix get the correct `anthropic-beta` header automatically, so Lee never looks up a header value.

**Thursday: commit the definitions.** The agent and its environment have settled down, so they become files in the repository:

```
agents/
environments/
claude-lock.json
```

Lee syncs them by hand for now and plans to move the same step into CI:

```sh
ant apply
```

The terminal remains the place to inspect what was synced.

**Friday: write the application.** Sessions and events are different in kind. They are dynamic, arising with every task and every turn, so Lee switches to the SDK inside application code. The program creates one session per task with `sessions.create()`, follows progress with `events.stream()`, reacts to tool calls and uses `events.send()` to send events.